`claude plugin validate` should be run on a Claude Code mod's directory before the mod is shared. One of its checks concerns the `name` in the plugin manifest: validation fails when that name is reserved for Anthropic's own plugins, and a name beginning with `claude-` is an example of a reserved one.

```bash
claude plugin validate ./first-mod
```